**The Claude Code feedback survey asked whether I'd share my transcript. If I agree, is it only the conversation, or does my `CLAUDE.md` go too?**

Your `CLAUDE.md` instructions are part of it. Claude Code 2.1.224, released August 7, 2026, changed the feedback-survey transcript share so that, with your consent, it also uploaded the model settings of the last request. Those settings consist of three things: the system prompt, which includes your `CLAUDE.md` instructions, the tool definitions, and the model parameters.

Secrets continued to be redacted, as they were before the change. When a share turns out too large, these added fields are the first to be dropped.